**Q: If I've confirmed that a Zoom Meeting SDK Unreal wrapper call is there in C++, I should still check Blueprint separately, right?**

Yes. The Unreal Meeting SDK versioning reference in the partner-built Zoom plugin for Claude (anthropics/knowledge-work-plugins) names two paths, C++ and Blueprint, and advises checking each of them. Its wording is: "Confirm wrapper API availability in both C++ and Blueprint paths." The wrapper here is the Unreal package of the Zoom Meeting SDK. Under that advice, finding an API in the C++ path completes half of the check, and the Blueprint path needs its own confirmation. The same applies in the other direction when the API was first found in Blueprint.